**How to write a segment prompt for the QuickDesign UGC video pipeline**

The QuickDesign skill's UGC video pipeline makes talking-avatar videos out of segments, each one a call to Seedance 2.0 reference-to-video (`seedance-2.0-r2v`). Prompts follow this skeleton, where `@Image1` labels the reference image:

```
@Image1 in the same exact setting throughout.
<one-sentence action/state for this segment>.
He/She/The person says: "<verbatim quoted speech>".
No music score. No subtitles or on-screen text.
Vertical 9:16 format.
```

1. **Quote the dialogue verbatim.** The pipeline document states that Seedance 2.0 generates audio matching the quoted speech and lip-syncs it within the segment. No separate text-to-speech (TTS) or lipsync step follows.

2. **Count the words.** A single segment should hold no more than 30. Beyond that, the document warns, pacing collapses to "chipmunk speed".

3. **Leave camera-motion verbs out.** When framing needs to be stated, describe the composition of the first frame. When the segment should match the natural framing of its reference image, say nothing about framing at all.

4. **Give the closer some movement.** The closing segment should not start from a "still life" reference, meaning an image in which the subject already holds the final pose, such as lying down, fully relaxed, hands at sides. From such an image Seedance 2.0 has nowhere to go and, per the document, produces 11 seconds of frozen output. Choose an action-loaded reference with the subject mid-gesture, and put motion verbs in the action line.

Steps 3 and 4 address different things: verbs that move the camera are ruled out, while verbs describing the subject's action are recommended for the closer.